# Direct execution in Claude Science: Windows and Linux compared

Claude Science can run code directly on your own computer through the Claude desktop app, so that the code can use software you have installed. Windows and Linux both support this from desktop app version 19.28495, and on Team and Enterprise plans both need an Owner to allow it. They differ in the operating system they need and in how direct running starts.

| | Windows PC | Linux computer |
| - | - | - |
| Operating system | Windows 11 24H2 or later with the November 2026 update | Linux kernel 5.14 or later |
| Switch | **Run directly on this PC** | **Let Claude Science run code on this computer** |
| Default for local code | Virtual machine | Direct, in a sandbox |

On Windows, direct running is a change from the default. In a chat that uses the PC, you select **Compute**, select the PC and turn on the switch, which then covers every Claude Science chat on that PC. Code gains the GPU and installed software. In exchange, malicious code could reach your files, and code can permanently delete files in folders you add. Arm PCs have a higher bar: they need the app's Arm version, 19.39161 or later, and Windows 11 26H1 isn't supported on them yet.

On Linux, turning on **Let Claude Science run code on this computer** is itself the step that runs code directly. The code runs in a sandbox, a restriction on which files and sites it can reach. It can use installed software, but files are less protected than they would be in a virtual machine.